**Q: My script built on the Claude Agent SDK restarted, and I never wrote down any session ID. Is there still a way to carry on from where the agent stopped?**

Yes. The continue option exists for this case and needs no ID. It resumes the most recent session, which is the conversation history the SDK saved to disk, in the directory. The option's name differs by language: `continue_conversation=True` in Python and `continue: true` in TypeScript.

In Python, the option goes on `ClaudeAgentOptions`:

```python
options = ClaudeAgentOptions(continue_conversation=True)
```

Keep in mind that continue picks the most recent session in that directory. If the run you want is an older one, you need its session ID and the `resume` option instead.